**Q: Install command for the Claude Code Receipts plugin?**

A: Run this in Claude Code:

```
/plugin install receipts@claude-plugins-official
```

The part before the `@` is the plugin's name, `receipts`. The part after it is the marketplace that the plugin comes from, `claude-plugins-official`, which is Anthropic's marketplace for Claude Code. Receipts is the plugin that turns your own session transcripts into a personal impact report. Once it is installed, the `/receipts` command generates that report, and with no argument it covers the last 30 days.